`github_repository` and `file` are two resource types that put material on disk for a Claude Managed Agents session. A `github_repository` resource mounts a repo from its URL, with optional `mount_path` and `checkout`, and its token is supplied at session setup. A `file` resource seeds a file that was first uploaded through the Files API, and the mount is read-only. Its fields are:

```
{type: "file", file_id, mount_path}
```